**Skeleton of a manual browser agent loop**

*Could someone sketch the whole loop for the browser toolset without the tool runner? I keep getting the message order muddled.*

Each pass calls `client.beta.messages.create`, appends `response.content` as an assistant message, and exits if there are no toolset calls. Otherwise it runs or skips each call in order, then appends all results as one user message. The toolset is in beta in the Anthropic Python and TypeScript SDKs. This Python version caps the loop at 10 turns, with `browser` as your driver instance:

```python
NOT_EXECUTED = "Not executed: an earlier action in this turn failed."
MAX_TURNS = 10

messages = [{"role": "user", "content": "Open example.com"}]
for _ in range(MAX_TURNS):
    response = client.beta.messages.create(
        model="claude-opus-5-6",
        max_tokens=1024,
        tools=[browser],
        messages=messages,
    )
    messages.append({"role": "assistant", "content": response.content})
    calls = [
        block
        for block in response.content
        if block.type == "tool_use" and block.toolset_name == browser.toolset_name
    ]
    if not calls:
        break
    results = []
    failed = False
    for call in calls:
        if failed:
            results.append(
                {
                    "type": "tool_result",
                    "tool_use_id": call.id,
                    "toolset_name": call.toolset_name,
                    "content": NOT_EXECUTED,
                    "is_error": True,
                }
            )
            continue
        result = browser.tool_result(call)
        failed = bool(result.get("is_error"))
        results.append(result)
    messages.append({"role": "user", "content": results})
```

After a failure, the browser use tool requires that the turn's remaining calls not run.